`lifecyclestage` and `hs_lead_status` are the two HubSpot contact fields that the lead-triage skill in Anthropic's small-business plugin uses as filters. The first keeps contacts whose stage is Lead or MQL (marketing qualified lead). The second removes contacts whose status is Unqualified. `hs_lead_status` has a second job as well: it acts as a tie-break when leads need to be ordered by something other than their score.